Three identical agents have appeared in a home-repair quoting tool's account, although the developer's script reported failure all three times and retried on each nonzero exit. The command had a misspelled field name:

```bash
ant beta:agents create \
  --name "My Agent" \
  --model '{id: claude-opus-5-6}' \
  --transform idd --raw-output
```

Claude Platform's `ant` CLI applies `--transform`, a GJSON path, to the response before printing. When the path matches nothing in a response body, the command exits with code 1, but the request has already gone out. A command that creates or changes a resource, such as this beta agent command, still creates or changes it.

The developer should correct the path to `id` and stop treating this failure as proof that nothing happened. The error and the response body are printed to stderr, where the result can be inspected.